**Q: Two Claude Code questions. I teleported a cloud session and got a warning about compaction. And `claude purge` wipes my data on Anthropic's side too, doesn't it?**

On the second point, no. Claude Code 2.1.311 changed `claude purge` to say that it deletes data only on this computer, not anything stored by Anthropic.

The warning comes from the same release. `/teleport` and `claude --teleport` now warn when a compacted cloud session loads from its last compaction. Compaction replaces earlier messages with a summary, so the warning tells you that the messages it summarized aren't in the local copy of the session.